**Q: Just checking before I use proposal-builder: my customer won't see those candid risk notes Claude writes, right?**

Right. According to the proposal-builder skill's output template in Anthropic's Small Business plugin, everything above the attachment in the review message is for the business owner alone. The risk section, headed "Worth knowing before you send", never appears in the customer document.

The template also governs how those notes are written. It tells Claude to keep the risk section honest and separate, and it gives the reason: "Softening it to be encouraging removes the only reason it exists." Risks are to be stated in plain terms. In the template's made-up example, one note says bluntly that a USD 900 allowance won't cover a lift if the lower-roof unit needs one.